An IT director at a logistics firm keeps sending staff a survey that asks which Claude products they actually use. Few people answer, and the results are guesses.

Measured figures are available from the Claude API's beta List User Activity endpoint (`GET /v1/organizations/analytics/users`), which is open to Claude Enterprise organizations and needs an API key with the `read:analytics` scope. Every row splits a person's activity by product:

- `chat_metrics` covers Claude.ai.
- `claude_code_metrics` covers Claude Code.
- `cowork_metrics` covers Cowork.
- `design_metrics` covers Claude Design.
- `office_metrics` covers Office Agent.
- `science_metrics` covers Claude Science.

Each row also carries `web_search_count`, the number of web searches performed. The director can request one UTC day with `date`, then turn each object into a set of spreadsheet columns. Data is typically available with a 1-day lag.